Claude Code's monitoring and auditing options include two export routes. With OpenTelemetry, an organization can export session, token and cost metrics to its observability stack. The Compliance API, available on Claude Enterprise, lets security teams pull activity and audit logs into a SIEM (security information and event management system). That API also lets them pull Claude Code session records from the CLI and the desktop app for audits and eDiscovery.